**Q: Our brokerage lives on checklists, and I spend half my day ticking off tasks on deals. If I add BoldTrail BackOffice to Claude, what does it offer for that side of the job?**

Checklists are one of the uses that the BoldTrail BackOffice listing in the Claude marketplace names, and several of its tools cover them. For transaction checklists, the plugin lists `add_transaction_checklist`, the plural `add_transaction_checklists`, and `delete_transaction_checklist`, along with `create_transaction_checklist_task` for tasks on a checklist. Buyer offers have `apply_buyer_offer_checklist_template`. Two tools mark tasks as done: `complete_transaction_task` and `complete_buyer_offer_task`. The list also includes `approve_task_exemption`.